**No token doesn't always mean a failure**

A city-guide publisher notices that finished guides are being written twice. The job runner treats any Claude reply that lacks a continuation token as broken and starts it again.

The runner uses Resumable Messages, the Claude Platform beta with the header `resumption-2026-10-08`. With it enabled, every response has `stop_details`, including the last one of a turn. When there is no `available` token, the next field to read is `stop_reason`.

A value such as `end_turn` means that the turn ends, so the runner handles the last response and leaves the guide alone. The values `max_tokens`, `server_timeout` and `pause_turn` mean something else when the token is missing: `stop_details.resumption` has another type, such as `unavailable`. Those stops need their own handling. The values `tool_use`, `refusal`, `schema_enforcement_failed` and `model_context_window_exceeded` each need separate handling too.